**The `:consent` command and looping sign-in popups**

`:consent`, invoked as `/claude-for-msft-365-install:consent`, is the command in Anthropic's claude-for-msft-365-install plugin that generates the admin consent URL for a Global Admin to approve. It is the remedy when the Claude Office add-in's sign-in popup closes immediately or loops, which means the tenant hasn't granted admin consent to the Claude app. In error pastes from the add-in, the problem shows as `user_canceled` in the raw error, because the broker maps any unclassifiable close to that value.